Triggering a Claude Code routine from a `limited` cloud sandbox in Claude Managed Agents (beta header `managed-agents-2026-04-01`) is checked against the routine's token, which counts as the key for that request. When the token belongs to another organization rather than the session's organization, the request returns 403. The error stands even if you trust that organization. It reaches sandboxes in stages from December 14, 2026, so move the trigger even if it still works.